A newsroom's tools developer is scripting the teardown of election-night Slack channels. His plan has a long preparation phase: strip every plugin, remove each skill, and unassign the channel's managers before asking Claude Tag to drop the channel.

None of that preparation is needed for the removal to succeed. In the Claude Tag API (beta, available to Claude Enterprise organizations only), a channel's plugins, skills, and channel managers don't stop a removal.

The script should handle the cases that do block one. Claude usually has to be off, or the request returns `400` with `slack_channel_enabled`; the fix is turning Claude off on the channel itself. A group direct message, or a channel with certain owner-managed settings such as a restricted runner pool, returns `400` with no `error_code`. A `503` means that the API couldn't read the settings it needed, and the request should be sent again.